Unquoted keys such as `role: user` are accepted when a message for Claude is typed at the shell through the `ant` CLI, which keeps a quick Messages API test short:

```bash
ant messages create \
  --model claude-opus-5-6 \
  --max-tokens 1000 \
  --message '{role: user, content: "What is a leap second?"}'
```

The text of the question stays in double quotes here. What appears in the terminal afterward is the JSON response from the API. The command doing this work is `ant messages create`.